Java's tool runner, a beta part of Anthropic's Java SDK that executes tools whenever Claude calls them over the Claude API, catches every exception thrown from a tool's function. It converts the exception automatically into a tool result with `is_error: true`. Intercepting that error before it is sent to Claude is not currently supported. Control over the error content stays inside the function: catch the exception there and return content of your own. The Java SDK does not log a failed tool, so that catch block is also the place to log the cause.